**Reviewing a flag migration before committing**

To let a user review every step before committing, a feature flag migration to Spotify Confidence is split into three parts. First the flags are planned, next the code changes are planned, and only then is the migration executed. Each migration offered by the Confidence plugin for Claude Code follows this sequence, and those migrations cover PostHog, Eppo, Statsig and Optimizely.